**Q: How does a `/feature-dev` run end?**

It ends with Phase 7, Summary, whose goal is to document what was accomplished. In this last step of the Feature Development Plugin's workflow, all todos are marked complete and you get a summary with four parts: what was built, the key decisions made, the files modified, and suggested next steps.

The example in the plugin's README is an OAuth authentication feature. Its summary records a decision to use a pragmatic approach with an OAuthProvider abstraction, lists `src/auth/OAuthProvider.ts` as a new file, and suggests next steps such as adding tests for OAuth flows and updating documentation.